**Too many throwaway tests, one frozen command**

All afternoon, a developer tuning a wine-list formatter started fresh chats and abandoned them. Now a command in her current chat won't complete, although the workers are running. On the self-hosted Claude Managed Agents Docker Compose stack, a development setup with 10 workers, she checks the sandbox containers:

```bash
docker ps --filter label=cma-server.sandbox
```

Ten entries mean every worker is taken. Adding `--format '{{.Label "cma-server.session"}}'` prints the session ID behind each container. In her `ant` CLI terminal, she presses Ctrl+C to leave the chat, which keeps the session running, and archives each listed session she no longer uses. Then she reconnects, with `SESSION_ID` holding the waiting session's ID:

```bash
ant beta:sessions archive --session-id <session-id>
ant beta:sessions connect "$SESSION_ID"
```

The stalled tool call finishes once a worker takes her session.